# Reverse lookup: from a resource name to its Claude Science plugin

Claude Science is a set of plugins in Claude. Each plugin can bring skills, which are instructions that Claude loads when a task calls for them, and connectors, which let Claude use an outside service. If you know the resource you want but not the plugin, find it in this table of seven plugins from the **Claude Science: Life sciences** set.

| If you need | Use this plugin |
| - | - |
| gnomAD, GWAS Catalog, ClinGen, FinnGen, or BioBank Japan | Human genetics |
| cBioPortal or CIViC | Cancer genomics |
| UCSC Genome Browser, JASPAR, UniBind, or Rfam | Gene regulation |
| GTEx Portal, CZ CELLxGENE CellGuide, or scvi-tools | Single cell |
| Reactome, STRING, IntAct, or Complex Portal | Pathways |
| GEO, PRIDE, ArrayExpress, MGnify, or MetaboLights | Omics datasets |
| Open Targets, Drugs@FDA, or openFDA | Drug research |

A few resources belong to more than one plugin. ClinicalTrials.gov is covered by both Cancer genomics and Drug research. PubMed is covered by those two and by Biomedical literature. ChEMBL is covered by Drug research and by Small molecules.

Two of these plugins do work beyond lookup. Single cell uses scvi-tools to combine and annotate cells, and Drug research builds a dossier on a disease or condition. Through openFDA, Drug research reaches drug labels, adverse event reports, recalls, shortages, and the National Drug Code Directory.